An equity research associate, Lucas, tells his agent to cite official filings. The links come back on the right government domain, yet some open a company's earnings announcement instead of its annual report.

Outcomes in Claude Managed Agents (beta) catches this if the rubric, the checklist a separate grader agent applies, names the document type. In the Claude Cookbook's example run, the rubric required GAAP net income or loss from a 10-K or 10-Q, cited to the SEC filing itself and not a press release. The writer agent cited a sec.gov page for EVgo's FY2024 net loss of $126.7M. The grader identified it as an 8-K Exhibit 99.1, an earnings press release as filed, and rejected it. The writer then found the 10-K on EDGAR.

Without that distinction, the loop would have ended one pass early with a worse brief. Lucas should list accepted forms and excluded ones in his rubric.